**Q: I've got a bunch of Snapchat ad sets and a nagging feeling they're all chasing the same people. If I remember correctly, the Snapchat Ads – Automations.app plugin for Claude has a skill that looks at audience overlap?**

You remember correctly. The skill is snapchat-ads-audience-review, part of the Snapchat Ads – Automations.app plugin in the Claude marketplace. Its listing describes a review of Snapchat Ads audiences at the ad-set level, and overlap is the first item named. The same review also covers prospecting, retargeting and test design, so beyond the question of ad sets sharing an audience, it can examine your prospecting and retargeting audiences and how your tests are designed.